**Auto mode and hook approvals in Claude Code**

Auto mode in Claude Code began ignoring some hook approvals in version 2.1.345 (December 10, 2026). The approvals it ignored were those coming from hooks that belong to skills, commands and agents. Two sources kept the ability: hooks in your settings and hooks in plugins could still approve. Where a hook was defined therefore decided whether auto mode accepted its approval.